**Q: A pull request in our repo concatenates `claude.googleapis.com` with the project and workspace to make a URL for the Python SDK. Should I approve that?**

Ask for it to be removed. With Claude Models on Google Cloud (Anthropic managed), SDK code should never contain a hand-written endpoint. The client assembles the URL itself from three inputs: the project ID, the workspace ID and the location, which defaults to `global`. The author only needs to supply the values:

```python
from anthropic import AnthropicGoogleCloud

client = AnthropicGoogleCloud(project="my-project", workspace_id="wrkspc_...")
```

Environment variables work as well: `ANTHROPIC_GOOGLE_CLOUD_PROJECT`, `ANTHROPIC_GOOGLE_CLOUD_WORKSPACE_ID` and `ANTHROPIC_GOOGLE_CLOUD_LOCATION`. The same rule covers this platform's clients in the other languages, all of which are in beta.